**Which stored rows should I refresh after the project usage fix?**

*We warehouse Get Chat Project Usage daily. I heard a correction was scheduled. Which dates and fields move?*

Refresh November 20, 2026 (UTC) and later. On November 23, 2026, Anthropic announced a fix to this Claude Enterprise Analytics API endpoint, to go live November 24. It applied from November 20 onward, so counts already pulled for those days can change. Earlier days were not recounted.

The endpoint had been leaving out some messages in project chats, for example those sent after a chat moves into a Cowork cloud session (a sandbox where Claude runs code). The fix counts most of those messages. `message_count`, `distinct_conversation_count`, and `distinct_user_count` can be higher, and more projects can appear, so allow for new rows as well as changed ones.